A restaurant chain's dashboard condenses each diner comment the moment a manager clicks on it. The developer, working in Python, wants one complete fast call, including the step that pulls out the answer.

With the Anthropic Python SDK, a low-latency request uses Claude Haiku 5.5 with effort, its main control for speed and cost, at `low`:

```python
client = anthropic.Anthropic()

message = client.messages.create(
    model="claude-haiku-5-5",
    max_tokens=1024,
    output_config={"effort": "low"},
    messages=[
        {
            "role": "user",
            "content": "Summarize this customer feedback in 2 sentences: [feedback text]",
        }
    ],
)
print(next(block.text for block in message.content if block.type == "text"))
```

The `low` level is the cheapest and fastest. Although the summary is only two sentences, `max_tokens` is 1024, which leaves room for the model's thinking. The last line walks through the blocks in `message.content` and prints the text of the first block whose `type` is `"text"`.